# Pull request: switch the Java ticket agent from Claude Sonnet 5.5 to Claude Opus 5.6

**Summary.** The agent calls the Messages API with the thinking type `between_tools`, which turns off up-front thinking on Claude Sonnet 5.5 and returns a 400 error on Claude Opus 5.6. This change replaces it.

Request body before:

```json
{
  "model": "claude-sonnet-5-5",
  "max_tokens": 4096,
  "thinking": { "type": "between_tools" },
  "messages": [{ "role": "user", "content": "..." }]
}
```

Request body after:

```json
{
  "model": "claude-opus-5-6",
  "max_tokens": 16000,
  "thinking": { "type": "adaptive", "display": "summarized" },
  "output_config": { "effort": "low" },
  "messages": [{ "role": "user", "content": "..." }]
}
```

**Thinking type.** Omitting `thinking` would also be valid. We keep the object because it holds `display`.

**Effort.** We want little thinking, so the effort level is `low`. Thinking tokens on Claude Opus 5.6 are billed as output tokens even if their text never comes back, and lower effort reduces them.

**Output limit.** Those tokens also draw on `max_tokens`, so the limit rises from 4096 to 16000 to leave room.

**Display.** Without `display`, `thinking` blocks arrive empty. `"summarized"` returns a mix of reasoning summaries and summaries of progress updates (longer text between tool calls). The alternative, `"updates"`, hides reasoning and summarizes only the updates, but it is in beta and requires the `thinking-display-updates-2026-08-18` header.

**For reviewers in other languages.** Our Java diff says `maxTokens`, as PHP does; C# and Go say `MaxTokens`, `Thinking` and `Display`; Ruby says `display_`. The budget field that Claude Opus 5.6 rejects, `budget_tokens`, is `budgetTokens` in Java and PHP and `BudgetTokens` in C# and Go.